Capability stated as a superlative points to one Claude API model. If a project brief says only "most capable model," or a user asks for the "most powerful" option, the ID to put in the code is `claude-fable-5-2`. That ID belongs to Claude Fable 5.2, and it is the same one a developer gets by saying "fable 5.2" or simply "fable."